Grace runs a small team making a WPF app for online cooking classes. She wants a cap on how often the preview picture is redrawn, rather than redrawing for every frame that comes in.

The WPF handler `OnPreviewVideoReceived` in the Zoom plugin's UI Integration Guide for Zoom Video SDK Windows throttles frames to about 30 fps with two lines, placed after the UI-thread check and before the frame is displayed:

```csharp
// Frame throttling (~30fps)
if (DateTime.Now - _lastPreviewVideoUpdate < _videoUpdateInterval) return;
_lastPreviewVideoUpdate = DateTime.Now;
```

`_lastPreviewVideoUpdate` records when a frame last passed the check, and `_videoUpdateInterval` is the minimum gap between updates. A frame that arrives sooner than that gap makes the handler return early, so it is never shown. Otherwise the handler stores the current time in `_lastPreviewVideoUpdate` and goes on to set `SelfVideoImage.Source` when the frame isn't null.